**I'm not a lawyer. Will the corporate-legal `/written-consent` skill treat me any differently?**

It will. The `/written-consent` skill, part of the corporate-legal plugin in Anthropic's claude-for-legal GitHub repository, has a consequential-action gate at Step 4.5, just before output. The skill tells Claude to read the `## Who's using this` heading in `~/.claude/plugins/config/claude-for-legal/corporate-legal/CLAUDE.md`. If the Role recorded there is Non-lawyer, Claude asks whether you have reviewed the consent with an attorney. The reason given is that executing a written consent, a signed board or committee approval adopted in lieu of a meeting, has legal consequences: it binds the entity and becomes a corporate record.